**Do we redo the organization setup for every customer we bring onto Enterprise Frontier Safeguards?**

No, you set up your organization a single time. To offer Enterprise Frontier Safeguards (EFS) to the customers you serve Claude to, which is in beta and needs Anthropic's approval, the setup has three parts:

1. Accept the terms.
2. Connect your bucket, where safety data is stored when you are the holder.
3. Create your workspaces.

What follows depends on two questions: whether end users can send open-ended prompts and get open-ended output, and who holds the key and bucket. Amazon Bedrock and Claude Models on Google Cloud (Google managed) have their own setup steps.